# Sandbox containers in self-hosted Claude Managed Agents

In the Docker Compose development stack for self-hosted Claude Managed Agents, workers run each session in a sandbox container of its own. Where tools execute matters because an agent can be allowed to act unprompted. An agent created from the following file has the built-in tools and permission to run them without first asking you:

```markdown
---
name: Quickstart agent
model: claude-opus-5-6
tools:
  - type: agent_toolset_20260401
---

You are a helpful assistant.
```

Two checks show where a tool call ran. The first works from inside: have the agent execute `hostname` with the bash tool. The answer is the container's name, prefixed with `cma-sandbox-`, which shows that the command did not run directly on your machine. The second works from outside, by filtering Docker's containers on a label:

```bash
docker ps --filter label=cma-server.sandbox
```

The container that the agent named appears in this output, provided that you look soon enough. A session outlives its containers. Each one exits about a minute after the end of a turn, and the following message to the session launches another. When the filter finds nothing, send a new message and rerun the command during the agent's reply.

The release's mock sign-in provider, used to try the server's console, adds a risk that involves these containers. It issues an administrator's token to any party that reaches it, which on Docker Desktop includes the sandboxes. Under some Docker Engine releases before 28.3.3, machines on your network are included too. Keep only throwaway data on a stack that uses it.